**Dremio Cloud: an MCP route into lakehouse data**

Dremio Cloud appears in the Claude marketplace with the tagline "Analyze and get insights from your lakehouse data" and an "Add to Claude" option. It is built on a Model Context Protocol (MCP) server that Dremio provides.

Dremio's listing describes that server as a way for AI agents to do three things with enterprise lakehouse data: access it securely, query it, and reason over it. All three happen through what Dremio calls its unified semantic layer, which is the agent's path to the data.

The listing also explains how an agent is treated once it is connected. In Dremio's words, agents "interact with data exactly as users do in Dremio." The listing spells out what that equivalence covers:

- fine-grained access controls,
- row- and column-level security, meaning restrictions that apply to particular rows and particular columns,
- shared business definitions.

Two of those three items concern permission, and the third concerns meaning. On the permission side, Dremio says its MCP server ensures that AI agents see only what they are authorized to see. On the meaning side, agents respect the same shared business definitions that apply to people working in Dremio. These statements are Dremio's own description of its product as presented in the Claude marketplace.